Dana runs a heating repair company and reads a morning brief before sending out her crews. One day the brief shows no open work orders. She could easily believe it, even though the real cause might be a broken link to her job software.

The build-connector skill in Anthropic's Small Business plugin, kept in the knowledge-work-plugins repository on GitHub, lists this failure mode as a gotcha called silent failure. A connector is the link that lets Claude pull data from another tool. The bad pattern is stated in one line: "Return an empty result when the fetch fails." The skill's reason is that a connector that stops working without saying so produces confidently wrong output, and the owner believes it. The skill therefore tells Claude to keep "no records" separate from "could not fetch" and to surface the failed fetch.